# Reference card: the numbers behind Claude API tool search

Tool search lets Claude find tools in a catalog instead of holding every definition in context. Both of its variants work on Claude 4.5 and later models. Several figures govern it, and they are easy to mix up because two of them involve the number 5.

| Figure | What it measures | Kind |
|---|---|---|
| 200 characters | Longest regex `pattern` | Maximum |
| 500 characters | Longest BM25 `query` | Maximum |
| 5 tools | Cap on matches per search when `limit` is absent | Default |
| 1 to 10,000 | Valid integers for `limit` | Range |
| 3–5 tools | Frequently used tools to leave non-deferred | Recommendation |

**The two length caps belong to different variants.** The 200-character cap applies after adding `{"type": "tool_search_tool_regex_20251119", "name": "tool_search_tool_regex"}` to `tools`. With that entry, the search input is a Python `re.search()` pattern that matches without regard to case, and it is not natural language. The 500-character cap applies to `{"type": "tool_search_tool_bm25_20251119", "name": "tool_search_tool_bm25"}`, whose input is a natural language `query`.

**`limit` is part of Claude's search input.** It sits beside `pattern` or `query`, and it is optional. This input raises the cap from 5 to 10:

```json
{ "pattern": "weather", "limit": 10 }
```

The value is a ceiling, so a search may return fewer tools than it allows.

**The 3–5 figure is the developer's decision.** It is unrelated to search results. Tools with `defer_loading: true` load only on discovery, while tools lacking the flag enter the context right away. Omitting the flag from the 3–5 most used tools makes them callable with no search.